# How to keep a restartable history with the streaming Python tool runner

When `client.beta.messages.tool_runner(...)` in the `anthropic` Python SDK (beta namespace) runs with `stream=True`, unparseable tool input raises `ValueError`. Recovery takes a new runner, because a consumed one cannot be iterated again. The Python runner also offers no `params` read, so you keep your own copy of the conversation while iterating. That copy is the mirrored history.

For every yielded stream, work in this order:

1. Take `message = stream.get_final_message()`.
2. Append it as the assistant turn.
3. Check `stop_reason`. Stop unless it is `tool_use` or `pause_turn`.
4. For a continuing turn, append `runner.generate_tool_call_response()` if it is not `None`.

```python
def mirror(runner, history):
    for stream in runner:
        for event in stream:
            print(event.type)
        message = stream.get_final_message()
        history.append({"role": "assistant", "content": message.content})
        if message.stop_reason not in ("tool_use", "pause_turn"):
            return message
        tool_response = runner.generate_tool_call_response()
        if tool_response is not None:
            history.append(tool_response)
```

Call `mirror` inside a `try` block. On `ValueError`, build a fresh runner from `history`.

Step 3 precedes step 4 because `generate_tool_call_response()` executes the tools. A turn that stopped for any other reason must never reach that call.

The `None` check covers paused turns. A `pause_turn` turn has no tool-call response, so nothing is added after its assistant message.

Step 4 cannot be skipped for `tool_use` turns. The value it appends is the user turn holding the matching `tool_result`, and the Claude API rejects a history in which a continued turn lacks its tool-result half.